Requesting a new Zoom access token for every API call is something the oauth skill of the partner-built Zoom plugin (Anthropic's knowledge-work-plugins repository) tells developers not to do in the S2S OAuth and Chatbot flows. One token should instead serve all requests, kept in Redis with a time to live that matches its expiration. The skill's name for this recommended approach is "Cache with TTL".